**How do I make Claude run my tvOS app on the Apple TV simulator?**

*The simulator exists and the runtime is installed. What do I say, and can I grab a recording afterward?*

Tell Claude which simulator you want when you ask it to run the app. In Claude Code Desktop, a prompt like this opens an Apple TV in the iOS Simulator pane (public beta, macOS):

```text
Build the app, run it on the Apple TV simulator, and check the settings screen.
```

Naming the Apple Vision Pro simulator works the same way for a visionOS app. The pane's own controls also let you switch to either simulator, save screenshots and recordings of it, and detach it. Both devices require Claude Desktop v18.35363.0 or later.